Customer data held in Bloomreach is the subject of several tools available to Claude. Two have schema in their names, `get_customer_schema` and `get_customer_property_schema`. The names of three others point to properties, a prediction score and recommendations: `get_customer_properties`, `get_customer_prediction_score` and `get_customer_recommendations`. These five tools are part of Loomi Connect, the Bloomreach plugin listed in the Claude marketplace.